Setting up zero data retention (ZDR) for end customers, a company's own customers, takes three steps on Claude Platform, Claude Platform on AWS, and Claude Models on Google Cloud (Anthropic managed or Google managed):

1. Get the terms.
2. Have an admin accept the terms.
3. Check eligibility, mark eligible end customers, and move their traffic.

The company shouldn't tell end customers that ZDR applies until access is on and it has recorded their eligibility, marked them, and moved their traffic.